A telemetry collector can go quiet without any warning notice after an automated job upgrades to Claude Code v2.1.282 or later. A possible cause is that the OpenTelemetry variables live under `env` in `.claude/settings.json` or `.claude/settings.local.json`, where they are now ignored. Setting them in the job's environment, a `--settings` file, managed settings, or user settings is the remedy. Verify delivery yourself after the upgrade, because no notice appears in an Agent SDK session or a non-interactive `-p` run.